**Where network and package settings appear for a cloud environment**

After an update through the Claude API, a cloud environment's package lists and network settings can be read from the response. In one example, `pandas` and `numpy` sit in the `pip` list, while `apt`, `cargo`, `gem`, `go` and `npm` are empty, all inside a `packages` object of `type: "packages"`. The host `api.example.com` sits in `allowed_hosts`, beside `allow_mcp_servers` and `allow_package_managers`, inside a `networking` object of `type: "limited"`. Both objects belong to the `config` field, marked `type: "cloud"`, in what the beta Update Environment method returns.